Filling a pitch deck template with data is handled, in Anthropic's Investment Banking Plugin, by the skill called pitch-deck. Producing an information-dense profile of a company for a pitch book is handled by the skill called strip-profile. The plugin, available in the anthropics/financial-services GitHub repository, lists this pair under Presentations, one of its three skill categories.